The privilege-log-review skill in Anthropic's claude-for-legal litigation-legal plugin gives Claude a fixed rule for subjective tests: keep the privilege designation on and flag the entry. It names four such tests, which are dominant purpose, reasonable contemplation, common-interest scope, and waiver by later sharing. Dominant purpose, for instance, comes up when in-house counsel handles both legal and business work and a communication could be either kind of advice. The skill leaves that call to the attorney.